**Does `runner.abort()` also shut down my own event loop's requests in a Claude Managed Agents client, or is more teardown needed? TypeScript SDK.**

`runner.abort()` is what stops the session tool runner, the helper that executes custom tools. Your event loop gets its own `AbortController`: the loop passes `stop.signal` to its requests, and `stop.abort()` goes in a `finally` block around the `Promise.all`.

```typescript
const runner = client.beta.sessions.events.toolRunner(session.id, { tools: [runTests], maxIdleMs: 0 });
const stop = new AbortController();
try {
  await Promise.all([runTools(), followSession(stop.signal).finally(() => runner.abort())]);
} finally {
  stop.abort();
}
```

You write both functions: `runTools()` iterates the runner, and `followSession` sends the `user.message` and follows the stream, reconnecting until the turn is over. Because `finally` runs on success or failure, the signal fires even if `runTools()` throws.